**Q: I'm about to join a data team and I dread learning where all the numbers come from. How did Anthropic's new data scientists use Claude Code for that?**

They handed it everything. Anthropic's July 24, 2025 article "How Anthropic teams use Claude Code" reported that new data scientists on its Infrastructure team fed the agentic coding tool their entire codebase in order to become productive quickly. Claude read the codebase's CLAUDE.md files and picked out the relevant ones. It then explained the dependencies in the data pipelines and showed which upstream sources fed into dashboards. Anthropic said this replaced traditional data catalog tools for those new hires.